**`meetingInvitation` and `meetingInviteLinksCreate`**

`meetingInvitation` and `meetingInviteLinksCreate` are operation IDs in the Zoom Meetings API, listed under the Invitation & Registration tag in the Zoom plugin's endpoint inventory in anthropics/knowledge-work-plugins. The first is a `GET` that retrieves a meeting invitation. The second is a `POST` that creates a meeting's invite links. In both paths, `{meetingId}` stands for the meeting, and the base URL is `https://api.zoom.us/v2`.

```
GET  /meetings/{meetingId}/invitation     meetingInvitation
POST /meetings/{meetingId}/invite_links   meetingInviteLinksCreate
```